**Q: Top spenders so far this month, Claude Enterprise, Python?**

Query the cost endpoint of the Usage and Cost Analytics API, grouped by actor and restricted to users. Set `starting_at` to the first moment of the month:

```python
client = anthropic.Anthropic()

cost_rows = client.beta.organization.analytics.cost.list(
    starting_at="2026-06-01T00:00:00Z",
    actor_types=["user_actor"],
    group_by=["actor"],
    limit=1000,
)
```

This example gives month-to-date spend for June 2026. The result has a single row for each member, and the default order puts the highest spend first, so your heaviest users are at the top with no extra sorting. The Admin API key needs the `read:analytics` scope. Read all pages if you want the entire organization.